**Q: Since Contract Reasoning is local, I figured OCR would work on an airgapped machine with no preparation. Correct?**

That is mistaken, because OCR in the Claude for Healthcare plugin's Contract Reasoning skill is not offline. The first OCR run downloads a tesseract language file, `eng.traineddata` (~15 MB), and caches it. On macOS the cache location is `~/Library/Application Support/tesseract-rs/tessdata/`.

On an airgapped host, pre-stage that file and set `TESSDATA_PREFIX`. Otherwise extraction of scanned documents fails with no obvious cause. Text-layer extraction is different and needs no network. It uses `lit`, the command for the liteparse extractor, with OCR turned off:

```bash
lit parse --no-ocr
```